`url_verification` is the POST that Slack sends immediately when an app's Event Subscriptions Request URL is saved. If nothing is listening on the tunnel at that moment, Slack reports "Your URL didn't respond" and the URL won't save. For the Slack × Claude Managed Agents bridge in Anthropic's claude-quickstarts repository, this fixes the order of setup. Start the bridge first:

```bash
bun run dev
```

Paste the URL into Slack only after that.